`thread.send(...)` submits one turn through the Python SDK helper for message threads, a beta feature of the Claude Messages API that keeps a conversation on the server briefly. The `thread` object comes from `client.beta.messages.thread(...)`, which takes the same fields as a Messages request and sends nothing itself. Text is found in the `text` blocks of the returned `content`.

```python
import anthropic

client = anthropic.Anthropic()

thread = client.beta.messages.thread(
    model="claude-opus-5-6",
    max_tokens=1024,
    cache_control={"type": "ephemeral"},
    system="You are a support agent for Acme. Keep replies short.",
)

response = thread.send({"role": "user", "content": "Where do I find my order number?"})
for block in response.content:
    if block.type == "text":
        print(block.text)
```